About 30 nonprofits took part in building a bundle of skills and connectors for Claude that covers fundraising, marketing, and hiring work. That bundle is the Claude for Nonprofits plugin. Its announcement appeared in the Claude changelog on claude.com, where the headline reads "Claude for Nonprofits adds a plugin for fundraising, marketing, and hiring."